A member who moves to the redesigned Claude projects beta on a Team or Enterprise plan and later wants the old version back can restore it, because the original is archived rather than lost. Work carried out in the new project stays behind, though, and isn't transferred back. This is how upgrading works for classic Claude projects, the folder-style projects that predate the redesign.